**`/plugin` in Claude Code: the question before removing a marketplace**

The `/plugin` command in Claude Code asks a question before it removes a plugin marketplace. Claude Code 2.1.327 (November 17, 2026) reworded that question so that it says the settings and saved data of the marketplace's plugins are deleted. The same release also stopped a marketplace's page in `/plugin` from showing an error that belongs to another marketplace.